"The AI Investment Firm", a guide from Anthropic, describes a sandbox setup for traders in the front office. Inside the sandbox, traders get either Claude Code or a lightweight agent app. That tool comes with skills for the analyses that the trading desk runs as standard. Claude's output in this use case is the notebook and the charts.